Preparing for an exam, writing a paper, and reviewing material are three student tasks that one Claude-powered app covers alongside homework help and visualizations. Exam preparation is personalized to a student's learning style and knowledge gaps. Writing support extends to research, formatting, and citations. For review, gamified study guides, flashcards, and quizzes are generated with immediate feedback. Anthropic's case study describes all of these as parts of Solvely, the learning companion from Solvely.ai.